The **Scope** tab of a Keycloak client scope is where a realm role is assigned, in a realm for self-hosted Claude Managed Agents. Each MCP server scope has such a role. It holds no other role, isn't among the default roles, and belongs to no group. Forgetting the assignment has a broad effect, since a client scope without a role goes to every agent.